Production-safe migration workflows, online DDL operations, VSchema setup and sharding patterns are among the topics in which Claude is said to gain deep knowledge, along with transaction handling, query optimization, indexing strategies and schema design. That claim comes from the Claude marketplace listing for the PlanetScale plugin, which credits this knowledge to the database skills the plugin includes.